**Our EU and US teams each have a Claude organization under the same parent. I made a `read:plugins` key in the US one. Why can't it see the EU plugins?**

A `read:plugins` key is confined to the organization it was created in, and so is a `write:plugins` key. Being linked under one parent organization doesn't change that.

Cross-organization reads in the Claude Enterprise Plugins API have two requirements. The key must have `read:org_audit` or `read:compliance_org_data` and have been created for all linked organizations. The organization you want to read must also have access to the Plugins API. With such a key, pass the EU organization's ID in the `organization_id` query parameter on a `GET` endpoint. With `read:compliance_org_data`, reads work only while the Compliance API is on.